**How many skills ship with the Wix plugin for Claude, and what do they cover?**

The Wix plugin for Claude provides 16 specialized skills. Its marketplace listing says that together they cover the full development workflow for the Wix CLI, the command-line interface used for Wix app development. The areas named in the listing are dashboard extensions, backend APIs, site widgets, service plugins and data collections in the CMS (content management system). The listing gives these five as the range of the coverage, so they aren't a one-by-one list of all 16 skills.